Mr. Adeyemi teaches chemistry, and in spring 2026 he made a set of practice quizzes in a chat with Claude. He published them and printed the links in his course handouts. Seeing how artifacts are shared now, he worries the old links are dead and blocks out a weekend to rebuild every quiz and reprint the handouts.

He can keep his weekend. The quizzes are Claude artifacts, pages that Claude builds beside a conversation. Artifacts made in a chat before September 16, 2026 still work, and their published links still open. His students can go on using the addresses in the handouts.

If he later wants to share one of these older quizzes or take it down, the Claude Help Center explains how to share or unpublish an artifact made before that date.